# Reference card: which analytics dimensions fail silently and which return errors

Claude Console and Claude Enterprise organizations share the endpoints of the Usage and Cost Analytics API, currently in beta under `anthropic-beta: analytics-usage-cost-2026-08-24`. They do not share every dimension, meaning every attribute that results can be grouped or filtered by.

## Scope

- All organizations: dimensions such as `model` and `actor`.
- Claude Console only: dimensions such as `api_key_id`.
- Claude Enterprise only: dimensions such as `slack_channel_id`.

## No error, no data

A Console organization that groups by `slack_channel_id` sees `null` in that field on every row, and the corresponding filter matches nothing. This is the general behavior for a dimension outside your organization's scope.

A typo in a model name is just as quiet: the filter matches no usage and the request is not rejected. List filters exist for most groupable dimensions and apply whether or not the request groups, so the mistake can hide in either kind of query.

## Errors

| Dimension | Fails when |
|---|---|
| `rbac_group_id` | Teams aren't available to the organization |
| `organization_id`, or the `organization_ids` filter (`organization_ids[]` in curl) | The caller is anything other than a parent organization's key |
| `claude_project_id` and project tags | The caller groups or filters by them and is not a Claude Enterprise organization with access to project tags; the status is `400` |
| Chat and session tags | They are included and the project tag conditions aren't met |

Parent organization keys follow separate rules for `claude_project_id` and tags, so the project rows above do not fully describe them.